**What one bad archive does to an HTTPS-hosted plugin marketplace**

On Claude Desktop 19.39161.0 or later, a broken download or a mismatched digest affects only the plugin concerned. That archive is skipped, any earlier version already on the device remains, and the rest of the marketplace is still offered. Older releases install nothing from the fetch and try again at the next sync. The digest comparison happens before unpacking, when Claude Desktop on 3P verifies the archive's `sha256` from `marketplace.json`.